Can your egress gateway get to DNS, the Kubernetes API, and your server without help from an internal address list? Check that when upgrading self-hosted Claude Managed Agents on Kubernetes from 0.17.0 or earlier. The same list can't carry IPv6 entries any more: the chart refuses them, so they have to be removed from your values. The setting in question is `egress.gateway.internalCIDRs`.